**Releasing video subscriptions when people or the session go away**

Video subscriptions in a Windows application built on the Zoom Video SDK are released at two moments: when a participant departs and when the session is left. For a single departure, the Zoom plugin's `video-sdk/windows` skill detaches that user's canvas from the window handle `videoWindow_` and removes the user from the subscription map `subscribedUsers_`:

```cpp
auto it = subscribedUsers_.find(user);
if (it != subscribedUsers_.end()) {
    IZoomVideoSDKCanvas* canvas = it->second;
    if (canvas) {
        canvas->unSubscribeWithView(videoWindow_);
    }
    subscribedUsers_.erase(it);
}
```

That code runs from `onUserLeave`. Calling `unSubscribeWithView` on all tracked canvases and then clearing the whole map is the job of `onSessionLeave`.